**Q: A teammate says the customer-research skill in Anthropic's customer-support plugin makes Claude think about who will read the answer before it starts looking anything up. Is she right?**

She is. Before searching, the skill tells Claude to clarify what it is actually trying to find, and the audience is one of the points to settle: the answer may be for the internal team, the customer or leadership. The other points concern the nature of the question. Claude asks whether it is a factual question with a definitive answer, a contextual question requiring multiple perspectives, or an exploratory question whose scope is still being defined. This clarification belongs to the first workflow step, parsing the research request.